**Q: An older script of ours sends `anthropic-beta: ce-plugins-2026-09-01` when updating a plugin marketplace. I thought that header was mandatory. Can I drop it?**

You can. The Update Plugin Marketplace endpoint of the Claude Plugins API (`POST /v1/organizations/plugin_marketplaces/{marketplace_id}`) accepts `anthropic-beta: ce-plugins-2026-09-01` but doesn't require it, so your script may keep it or remove it. The catch is that a request without the beta header has to send `anthropic-version`, even though that header is listed as optional. If you remove the beta line, make sure something like this is present:

```bash
-H 'anthropic-version: 2026-10-21'
```

The endpoint is for Claude Enterprise organizations only, excluding those with HIPAA readiness enabled.